**Q: My SKILL.md keeps growing. I figured the agent only reads the parts it needs, so length doesn't matter. True?**

That isn't how Agent Skills work. Once an agent has decided to activate a skill, it loads the entire `SKILL.md` file, not selected parts. For that reason, consider splitting longer content into referenced files, which agents load only when required. The recommendation is to keep the main `SKILL.md` under 500 lines and move detailed reference material elsewhere, for example into the optional `references/` directory. Link to it with a path relative to the skill root:

```markdown
See [the reference guide](references/REFERENCE.md) for details.
```

The core instructions then load on activation, while the detail in `references/REFERENCE.md` is read only when a task calls for it.